**Design note: automating the member lifecycle in Claude Enterprise**

*Goal.* Replace manual people administration for our Claude Enterprise (claude.ai) organization with calls to the Admin API's user management endpoints. They cover member listing and email lookup, role changes, removal and sign-out, invites, groups with their membership, and reads of custom roles. All paths below sit on `https://api.anthropic.com`.

*Joining.* We invite a new hire with `POST /v1/organizations/invites`, which sends an invitation email. The person becomes a member by accepting it. To follow progress we read all invites with `GET /v1/organizations/invites`, or one with `GET /v1/organizations/invites/{invite_id}`.

*Cancelled start.* When a hire falls through before accepting, `DELETE /v1/organizations/invites/{invite_id}` withdraws the invitation. Withdrawal applies before acceptance; afterward we act on the member.

*Team placement.* We add a member to a group with `POST /v1/organizations/rbac_groups/{rbac_group_id}/members` and confirm with `GET` on that same path. A transfer between teams is an add to the new group plus `DELETE /v1/organizations/rbac_groups/{rbac_group_id}/members/{user_id}` on the old one.

*Lost laptop.* The person still works here, so removal is the wrong tool. `POST /v1/organizations/users/{user_id}/sign_out` signs them out everywhere and keeps their membership. This endpoint is in beta.

*Leaving.* `DELETE /v1/organizations/users/{user_id}` removes the member from the organization. The job skips anyone holding `owner`, `membership_admin` or `primary_owner`, since this API cannot remove members in those administrative roles.

The service thus contains three different `DELETE` calls: one for an unaccepted invite, one for a group membership and one for an organization membership. Each gets its own clearly named function.